**Q: Got a `429` from Zoom's REST API. Does the Zoom plugin's high-volume pattern treat that the same way as a server error?**

Yes, `429` and `5xx` responses share one fallback. The High-Volume Meeting Platform use case handles either response from the Zoom REST API in two stages. First, retry with jitter, meaning random variation in the wait between attempts. Then queue the request for a delayed retry. The architecture has matching components: an Outbox / Queue behind the Command Service, and Retry Workers in the recovery part. This guidance comes from the Zoom plugin, a partner-built Claude plugin in Anthropic's knowledge-work-plugins GitHub repository.